A broad audit can produce a long list of subtasks, yet only ten subagents run at a time in Anthropic's Python example of an orchestration mode, a Claude API session switch for parallel delegation. The queue for a single Workflow tool call may hold up to 200 entries, so planning is not limited by the execution cap. The queue ceiling is `MAX_TOTAL_SUBTASKS` and the simultaneous ceiling is `MAX_CONCURRENT`. The latter has no effect in the PHP port, which runs subagents sequentially.